# A name and a format that disagree

A theater company's screening service raises a spoofing alert: an upload to Claude is named `act2.pdf`, but its type is a Word document. The stage manager says she only overwrote an existing file with a new draft.

Her account fits how Inference hooks (Claude Enterprise only) build file frames for file checks (beta). When an upload replaces a stored file, `file_name` is the stored file's name, while the rest of `file` (`media_type`, `size_bytes`, `sensitivity_labels` and `content`) describes the new file.

The AI security server can't confirm her story, because nothing in the frame tells a replacement from a new upload. A caller can also choose `file_name` and influence `media_type`, so a mismatch proves neither case. The developer should stop treating it as evidence and decide from the labels or, when `content.type` is `base64`, the new file's bytes.